A tabletop role-playing group keeps its campaign history in one long text file. The member who wrote their Go lore bot pastes the whole history into a string constant and wants a cleaner way to give it to Claude.

The Files API fits: the file is uploaded once, and later message requests point to it by ID. With Claude API Go SDK 1.65.0 or later and no beta header, the minimal upload is:

```go
f, _ := os.Open("./upload_me.txt")
defer f.Close()

meta, err := client.Files.Upload(ctx, anthropic.FileUploadParams{
    File: anthropic.File(f, "upload_me.txt", "text/plain"),
})
```

`os.Open` supplies the reader, `defer f.Close()` releases it, and `anthropic.File()` adds the filename and content type. After checking `err`, the bot saves `meta.ID`. That value is the `file_id` that subsequent message requests reference.